**The Two SciSpace Tools Compared**

The SciSpace plugin in the Claude marketplace, which gives Claude access to scholarly papers, provides exactly two listed tools: `search-papers` and `add-column`. Their names line up with the two stages of work that the listing describes, finding papers and then extending the results into an evidence table.

| | Searching | Adding columns |
|---|---|---|
| Tool name | `search-papers` | `add-column` |
| Starting point | A topic or research question | Existing search results |
| Outcome | A table of relevant studies | An evidence table for side-by-side comparison |
| Sample prompt from the listing | "Find recent studies on intermittent fasting and cardiovascular health." | "Add columns for methods, population sample and findings." |

One more suggested prompt begins with a search and ends with a request for summaries: "Search papers on retrieval-augmented generation and summarize the top 5."

In the second stage, the added columns are AI-generated. Examples given in the listing are methods used, population and sample, results, findings, limitations, datasets, research gaps and future research. With such columns in place, a reader can compare the studies side by side.

According to the listing, SciSpace is built for several kinds of work. These include literature reviews, systematic reviews and meta-analyses, as well as background research for a thesis, a dissertation or a grant proposal. Checking what the evidence says on a clinical or scientific question is also a stated purpose. The listing describes the plugin as useful for students, academics, clinicians and R&D teams.